**Q: Firecrawl had already built its own Claude bot. So when they switched to Claude Tag, they shut that bot down all at once, right?**

No. In late June 2026, Firecrawl began moving work from its own Claude-powered bot to Claude Tag, Anthropic's agent for team channels, one workflow at a time. The bot was not fully retired either: Firecrawl kept it, though only for jobs wired into its support system.

Anthropic's case study points to two advantages of Claude Tag. It reads the whole Slack thread and posts its work back into it, where the team can see and steer it, and Firecrawl's bot couldn't do that. Firecrawl also doesn't have to maintain the sandboxes that Claude Tag runs in.